PostToolUse is one of the components included in Databases on AWS, a plugin in the Claude marketplace that offers database guidance for the AWS database portfolio. Its entry in the plugin's listing reads "Runs after a tool call," which identifies the moment at which it executes. It is listed under "What's included" together with Aurora Dsql, Awsknowledge, Cloudwatch and dsql.